One request may need a strict security review and the next a basic one, from the same subagent name. The Claude Agent SDK, in both Python and TypeScript, handles this by letting the definition be produced when the query is made. The TypeScript form calls a function within the `agents` option:

```typescript
function createSecurityAgent(securityLevel: "basic" | "strict"): AgentDefinition {
  const isStrict = securityLevel === "strict";
  return {
    description: "Security code reviewer",
    prompt: `You are a ${isStrict ? "strict" : "balanced"} security reviewer...`,
    tools: ["Read", "Grep", "Glob"],
    model: isStrict ? "opus" : "sonnet"
  };
}

const options = {
  allowedTools: ["Read", "Grep", "Glob", "Agent"],
  agents: { "security-reviewer": createSecurityAgent("strict") }
};
```

A function like this, returning an `AgentDefinition`, is a factory for dynamic agent configuration.